**I treat every 409 as "sleep and resend." Is that fine for IP allowlist writes?**

Only for one of the two 409 codes. The Claude Admin API's IP allowlist endpoints (beta, header `admin-ip-allowlist-2026-10-22`) tell them apart in `error.details.error_code`.

`ip_allowlist_busy` means another change to the organization was in progress. Waiting a few seconds and sending the same request again is the right response.

`ip_allowlist_version_mismatch` means the `ip_ranges_version` you sent, the value identifying the list you read, doesn't match the stored list. Nothing was saved, and sleeping won't refresh that value. Read the list again with `GET /v1/organizations/ip_allowlist`, apply your change to the ranges it returns, and send the result with the version from that read.